**Does the Claude Agent SDK really use the same machinery as Claude Code?**

It does. Anthropic released the Claude Agent SDK so that teams could build their own agents on the machinery that runs Claude Code, its agentic coding tool, instead of maintaining a homegrown loop of model calls and tool runs. According to Anthropic, this was the point at which agents became practical for a lot of teams. The reasons it gives are that the harness arrived already tuned for Claude, that it came with infrastructure primitives, and that it kept improving as Claude Code did.